The setup guide for the Slack × Claude Managed Agents bridge, `managed-agents/slack/skill.md` in anthropics/claude-quickstarts, gives three pieces of advice for limiting the damage of prompt injection through Slack messages. Keep secrets out of the agent's sandbox. Scope any repository or MCP credentials you add to what a hostile message should be able to touch. Consider switching `environments/slack-assistant.yaml`, the environment definition, to `limited` networking with an allowlist, since the sandbox otherwise has unrestricted egress.